A developer named Tomás is porting a Model Context Protocol (MCP) client for a recipe app. His old code learned everything in one opening exchange: which protocol version to speak and what the server offers. He wants to know where those jobs went in the stateless design.

MCP proposal SEP-2575, "Make MCP Stateless" (created 2025-06-18, status Final), unbundles that initialization handshake, which mixed protocol negotiation with capability discovery, into discrete, single-purpose RPCs. Discovery is handled exclusively by `server/discover`, so Tomás calls it to learn about the server. Capabilities are handled per request, either through the `_meta` field that a request carries or through the `subscriptions/listen` RPC, which opens a subscription to server notifications.

Because SEP-2575 records the design as accepted and does not reflect later protocol changes, Tomás checks the current MCP specification for authoritative requirements before he ships.